**`budget_tokens` with `"enabled"`: the setup for Claude 4.5 and earlier**

`thinking: {"type": "enabled", "budget_tokens": N}` is the extended thinking configuration in the Claude API, with `N` standing for the number you supply. It is the one to use on models that support only extended thinking, meaning Claude 4.5 and earlier. Those models have no adaptive thinking. Sending them `thinking: {"type": "adaptive"}` results in a 400 `invalid_request_error` with this message:

```text
adaptive thinking is not supported on this model
```